**Q: I need to ask our DBA for help with a Kubernetes restore of self-hosted Claude Managed Agents. What access and actions should I request?**

Ask for a database administrator login, which a Kubernetes restore uses to create, rename, and delete databases. To create the database that receives the backup, the administrator connects to the `postgres` database and runs:

```sql
CREATE DATABASE <database>_restored OWNER <role>;
```

Here `<database>` and `<role>` are the database and role named in your server's connection string.

Request one more action right after that statement. If your current database restricts `CONNECT` or has default privileges, the administrator repeats those settings on the new database. Otherwise, any PostgreSQL role can connect to the new database and read its live session text.